Misuse can show up as a pattern spread over many requests, and Anthropic runs automated systems to detect such patterns. For a workspace on Enterprise Frontier Safeguards (EFS, in beta), the data those systems examine sits in the customer's cloud account, and the customer's own team handles review of what they find. In the Claude Platform vocabulary, these systems are called automated safety monitoring.